**Text that outgrows a field in a Claude Code mod**

If a user writes more text than a Claude Code mod's multi-line field can show, the text scrolls within the field for as long as the field has the focus. The field's size comes from the `rows` prop of the `Input` element, capped at the height of the surrounding pane or band. A large `rows` value in a short pane therefore yields only the pane's height.

```javascript
Input({ key: 'note', label: 'Note', rows: 4, placeholder: 'Write a note', onSubmit: () => {} })
```

The terminal and Desktop app honor `rows` from Claude Code v2.1.301 onward. Older versions and the VS Code extension show one line.